Which parties see the IDs inside a Claude Tag identity token? The token names the organization and the agent, and for a request that originates in Slack it can also include the Slack workspace ID and channel ID, in `slack_workspace_id` and `slack_channel_id`. Anthropic delivers the token to no one except the destinations that the organization has itself connected in **Federated agent access**.